A resume returns a paused Claude Managed Agents agent to service after a risk detection fix. New sessions can start again, and a session that the pause stopped continues at its next message. One effect of the pause remains: the sandboxes that it ended, for all of the agent's sessions, don't come back. With automatic pause on, the next check can pause the agent again.